The algorithmic-art skill in Anthropic's anthropics/skills repository has Claude hide a conceptual reference, drawn from the user's request, inside each generative piece. According to the skill, the reference must be refined enough to enhance the work's depth without announcing itself. Someone familiar with the subject should feel it intuitively, while everyone else simply experiences a masterful generative composition. The skill's comparison is a jazz musician quoting another song, which only those who know will catch.